# Walkthrough: Following One SPIRE Token to the Claude API

Consider a summarization service whose SPIFFE ID is `spiffe://prod.example.com/summarizer`. The name follows the pattern `spiffe://<trust-domain>/<path>`, the stable identity URI that SPIFFE gives each workload. The service reaches the Claude API through Workload Identity Federation (WIF), and SPIRE, the SPIFFE reference implementation, issues its identity.

**Groundwork.** The trust domain runs the SPIRE OIDC Discovery Provider, a standalone helper that publishes `/.well-known/openid-configuration` and a JWKS (JSON Web Key Set) endpoint for the trust domain's JWT signing keys. An administrator has registered that discovery URL with Anthropic as a federation issuer and has written a federation rule that matches `spiffe://prod.example.com/summarizer`. The rule's `audience` matcher holds `https://api.anthropic.com`.

**The request.** The service asks the Workload API for a token by calling `FetchJWTSVID` with the audience `https://api.anthropic.com`, which is always the value to request for the Claude API. Had the team used spiffe-helper to fetch tokens, the same string would go in its `jwt_audience` setting.

**The token.** SPIRE issues the identity on demand as a JWT-SVID. Despite the name, this is an ordinary signed JSON Web Token, with the SPIFFE ID in its `sub` claim.

**The exchange.** The service presents the JWT-SVID to Anthropic's token-exchange endpoint. Because the discovery provider connects the trust domain to standard OIDC, the token validates like any other OIDC token, using the signing keys that the provider publishes.